**A setting in our organization seems to have a new value, yet the Compliance API Activity Feed has no entry for it. How is that possible?**

One way is a changed default. Activities such as `claude_organization_settings_updated` are written when someone saves a change to a setting. If Anthropic changes a setting's default, the Activity Feed records no activity for it. The feed is a history of saved edits, which makes it the wrong place to learn what a setting is right now. For the current value, call the Get effective organization settings endpoint.